Accepted risk, in the Compliance API's Security posture results, lets a control count as passed while the acceptance is in effect. Such controls have the `rating` `passed` and a `status` of `failed_check_accepted_risk` or `attested_accepted_risk` in the response of `GET /v1/compliance/organizations/{organization_id}/security_posture`. The acceptance has a limit: if Anthropic rewords the control's current value, an accepted risk on that value is not in effect. The response reports a control's current value in the `current_value` field, for example `"Off"`.